**When streaming fails in Claude Code**

If streaming fails, Claude Code falls back to a non-streaming request. To make truncation of such requests less likely, version 2.1.83 (March 25, 2026) gave them a 64k token cap in place of 21k and a 300s local timeout in place of 120s. For users who did not want the fallback to happen, the same version introduced an environment variable that turned it off: `CLAUDE_CODE_DISABLE_NONSTREAMING_FALLBACK`.